Fetching a server's tool list once and relying on it for the following turns is possible with the MCP connector on the Claude API and Claude Models on Google Cloud (Anthropic managed). Two habits make it work. The client stores each assistant message unfiltered and returns it in that form, and it keeps the `mcp-client-2026-09-15` beta header on all requests whose history includes a fetched list. The lists are held in the `mcp_tool_listing` blocks at the start of the response that fetched them.